**How model, prompt and effort depend on each other**

Model, prompt and effort are the three parts of the configuration that an eval-driven cost-reduction search tunes for a Claude app. They are not independent, and the later stages of the search are ordered around their dependencies.

| When this changes | What becomes doubtful | Evidence | Response |
|---|---|---|---|
| Model | Prompt gains | Measured | Freeze the model before hillclimbing the prompt |
| Prompt | Earlier failures of cheaper cells | Measured in one migration | Re-probe one cheaper cell |
| Effort | The winning prompt | Direct interaction unmeasured | Finish with a joint confirm |

**Model to prompt.** Hillclimbing means editing the prompt round by round against the eval. Its wins stay with the model they were earned on: improvements of +30 and +15 points on two model families were each specific to their model, and one newer model had a failure mode that prompting could not address at all. A climb run before the model is fixed is wasted.

**Prompt to cell verdicts.** A cell is a model × effort pairing. One that failed under an old prompt may be viable under the cleaned one, so the search retries a single neighbor down-left of the incumbent, meaning one effort notch lower on the same model, or one tier lower at the effort level that just passed.

**Effort to prompt.** The best prompt was chosen at the earlier effort point, and a prompt tuned under rich thinking may not survive a cut. The last effort re-sample therefore serves as a pre-registered confirm of model, prompt and effort together. Its score is the one reported, and the scores from the selection rounds are not the headline.